To stop Claude from rerunning commands outside Claude Code's Bash sandbox, such as after they fail, you need a change from the default, which permits that request. The change leaves two exceptions in place, since commands typed after `!` and commands matching `sandbox.excludedCommands` can still run unsandboxed. Make it by running `/sandbox`, opening the **Overrides** tab, and selecting **Strict sandbox mode**.